**Where warnings appear in a marketplace validation report**

A code such as `marketplace_sync_zipball_symlink_dangling` marks a warning in a plugin marketplace validation report from the Claude API, and warnings never turn `valid` false. A warning object pairs that `error_code` with a `message`, which says what to do, if anything:

```json
{
  "error_code": "marketplace_sync_zipball_symlink_dangling",
  "message": "message"
}
```

Such objects are collected in a `warnings` array next to the plugin's `name`, and those per-plugin entries form `plugin_warnings`. Validate Plugin Marketplace Archive returns this structure to Claude Enterprise organizations; it is unavailable to Claude Console organizations and those with HIPAA readiness enabled.